**Q: My Alpine machine has Claude Code from the stable apk repo. I figured setting `autoUpdatesChannel` to `"latest"` in settings.json would get me new releases right away. Is that how it works?**

Not for apk. Installations from Claude Code's apt, dnf, and apk repositories pick their release channel by repository rather than by that setting. On Alpine Linux, switching takes two edits to `/etc/apk/repositories`: delete the `stable` line, then append the `latest` one.

```sh
sed -i '\|downloads.claude.ai/claude-code/apk/stable|d' /etc/apk/repositories
echo "https://downloads.claude.ai/claude-code/apk/latest" >> /etc/apk/repositories
```

The `latest` repository serves every release as soon as it ships. Claude Code won't update an apk installation by itself, so pull new versions with `apk update && apk upgrade claude-code`.